**We didn't store the IDs that failed with `Invalid claude_gen_file_id format` last fall. Are those files recoverable?**

You can get them by exporting the chats again through the Claude Compliance API and downloading the files that you're missing. The December 28, 2026 release notes gave that advice for anyone who hadn't kept the IDs. Teams that did keep them were told to retry those IDs.

The cause was a bug that lasted until December 11, 2026. It made the generated-file download and metadata endpoints reject IDs beginning with `claude_file_`, answering with a 400 and the message you quoted. An export run during that time could therefore miss files. The endpoints now accept every ID in a chat message's `generated_files` array.